The engineer behind a university library's catalog assistant set a calendar reminder to reissue a TLS certificate by hand every few months. She would rather have a command decide when it is due.

A Docker Compose install of a Claude Enterprise MCP tunnel includes one. The stack's proxy, `mcp-proxy`, uses a server certificate that lasts 90 days. The setup component's `renew-cert` command renews it when 30 days or less remain, the window expressed by `--renew-before=720h`. She substitutes her deployment directory's path and runs it once as a test:

```bash
cd /path/to/mcp-tunnel && docker compose run --rm -T setup renew-cert --output=dir:/data --renew-before=720h
```

On a new install the log shows `server certificate not yet due for renewal; skipping`, which is the expected result. The command is then scheduled daily. It applies unless the deployment uses its own server certificate, an option that runs no setup component.